**Q: I'm adding Agent Skills support to my own coding agent. What do I actually show the model at the start of a session? The whole skill files?**

No, only a catalog. Agent Skills uses progressive disclosure, a three-tier loading strategy, and tier 1 is a short listing that the model sees from session start. For every skill your agent discovered, include its `name` and `description`, and optionally its `location`, which is the path to that skill's `SKILL.md` file. The full instructions stay out of context until the skill is activated.

The format is up to you. XML, JSON and a plain bulleted list all work, so choose the structured format that suits your stack.